**I already have Member status on the MCP Contributor Ladder, so that makes me a WG Member in the Working Groups I join, right?**

No, the two titles are separate. In SEP-2149, the Final Model Context Protocol proposal on group governance created 2025-01-15, "WG Member" is a participation level specific to one group. "Member" on the MCP Contributor Ladder is an org-wide role, defined alongside Maintainer, Core Maintainer and Lead Maintainer. You can hold org-wide Member status without being a WG Member of a given group. The reverse is also true: someone can be a WG Member in a specific group without holding org-wide Member status.